Microsoft Foundry, Claude Models on Google Cloud (Google managed or Anthropic managed), Claude Platform on AWS, Amazon Bedrock including bedrock-runtime, and the Claude API share a stable listing for one topic. The models covered, grouped by family, are:

- Fable: `claude-fable-5`, `claude-fable-5-1`, `claude-fable-5-2`
- Mythos: `claude-mythos-5`, `claude-mythos-5-1`, `claude-mythos-5-2`
- Opus: `claude-opus-5`, `claude-opus-5-5`, `claude-opus-5-6`
- Sonnet: `claude-sonnet-5-5`, `claude-sonnet-5-6`
- Haiku: `claude-haiku-5-5`

That topic is refusals and fallback: a safety classifier declining a request, and the request being sent to another model. The server-side and client-side ways of retrying carry beta status.